**Q: Our Claude Desktop settings on Windows come from Intune, so I have no file to upload to the admin console. How do I get one?**

Export it from a device that has the policy; this applies to Group Policy too. Open Command Prompt in a folder that doesn't sync to a cloud drive and run:

```bat
reg export HKLM\SOFTWARE\Policies\Claude claude-policy.reg /y
```

This creates `claude-policy.reg` in that folder, ready to import into the Enterprise Admin Console. If no file appears, or the console finds no settings in it, run the command again with `HKCU` in place of `HKLM`.

Delete the file once it's uploaded. Every value in it is plain text, including any credential the policy sets.